When creating a GitHub App by hand to connect GitHub Enterprise Server (GHES) to Claude Code, the webhook URL is not available at the start, because Claude produces it only once the connection has been saved with **Add configuration**. The app's webhook settings on GHES are therefore completed afterward, with that URL and with a webhook secret matching the one entered in the form. To retrieve the address, open the connection's **More options** menu and choose **Copy webhook URL**. Connecting GHES requires a Team or Enterprise plan.